If your PHP code only passes enum cases in and sends requests, the enum change in v1 of the Claude API PHP SDK leaves it working as it did. The API receives the same JSON, response objects are built as they were, and either a case or its value is still valid input. The stored form now lines up with the property types that were already declared. Only code that reads a property and compares it with a case is affected, because `with()` and setters such as `withAllowedCallers()` store the case's value in this release for API version `2026-10-21`.